**Whole `main.rs` for Claude Opus 4.6 on Amazon Bedrock, imports included?** *Fragments keep leaving me guessing.*

Here is a complete program for the Anthropic Rust SDK:

```rust
use anthropic::{
    platforms::bedrock,
    types::messages::{MessageCreateParams, MessageParam},
};

#[tokio::main]
async fn main() -> anthropic::Result<()> {
    let client = bedrock::ClientBuilder::from_env()
        .region("us-west-2")
        .default_header("anthropic-version", "bedrock-2023-05-31")
        .build()?;

    let params = MessageCreateParams::builder()
        .model("global.anthropic.claude-opus-4-6-v1")
        .max_tokens(256)
        .messages([MessageParam::user("Hello, world")])
        .build();
    let message = client.messages().create(params).await?;
    println!("{}", message.text());
    Ok(())
}
```

`from_env()` relies on the default AWS credential providers, such as `~/.aws/credentials` or the `AWS_ACCESS_KEY_ID` and `AWS_SECRET_ACCESS_KEY` variables. Keep the `anthropic-version` header whenever the model is numbered 4.6 or lower, where it is required. The function is async under `#[tokio::main]` and returns `anthropic::Result<()>`, and `message.text()` yields the reply to print.